**`staggered` receives the fixed version of a release**

The `staggered` channel, Claude Desktop's slower release channel, picks up any fix Anthropic has made to the release chosen for it. The fixed build differs from the original only in the last part of the version number. As an example, v19.9903.0 and its fix v19.9903.1 both came out on a Thursday, and on the next Thursday Anthropic moved `staggered` to v19.9903.1. An administrator forecasting the next `staggered` version should therefore check whether the expected release has a fix.